`[data-testid='stStatusWidget']` selects Streamlit's status widget, which `drive.py` in the `verify` skill of Anthropic's claude-quickstarts computer-use-demo uses to tell whether the sampling loop is still going. The widget is present while the script runs. Waiting ends when it is gone, at least two chat messages exist and a recheck four seconds later still finds no widget, or when the deadline passes.

```python
running = page.locator("[data-testid='stStatusWidget']").count() > 0
msgs = page.locator("[data-testid='stChatMessage']").count()
if not running and msgs >= 2:
    time.sleep(4)
    if page.locator("[data-testid='stStatusWidget']").count() == 0:
        break
```